**One profile, two Claude organizations?**

*A customer of ours runs two Claude organizations. I'd like to attach both to the single user profile we keep for them. Does linked billing allow that?*

Not at the same time. In Claude Platform OAuth linked billing, which is in beta, a connection is the record that ties a customer's Claude organization to one of your app's user profiles, and it is limited from both ends. A profile can hold one connection at a time, and an organization can hold one connection to your app at a time. Linking the second organization to an occupied profile returns `user_profile_already_linked`, and no new connection is made. You get the same error in the reverse case, when a second profile tries to link an organization that is already connected to your app.